**Checking where an answer came from**

A service supervisor is wary of letting her team act on an assistant's answer that they cannot verify. Before anyone orders a part or follows a repair step, she wants them to be able to open the original record.

The Motherboard connector for Claude is described as supporting that check. Motherboard is a service knowledge platform for field service teams, and the connector lets Claude read a company's Motherboard workspace. According to the connector's listing, every answer can cite the exact record, SOP (standard operating procedure) or document page it came from, with a link back to Motherboard. A technician on her team who gets an answer about a procedure can follow that link into Motherboard and read the cited SOP or manual page directly, then decide whether it matches the job.